# Two kinds of service in one Compose file

The quickstart for MCP tunnels, a research-preview feature of Claude Platform, defines three Docker Compose services that fall into two groups. The tunnel stack consists of `mcp-proxy` and `cloudflared`. The third service, `hello-mcp`, is a sample MCP server that runs alongside them.

The groups name their images differently. Both tunnel-stack images are fixed by an `@sha256:` digest: `us-docker.pkg.dev/anthropic-public-registry/images/mcp-proxy` and `cloudflare/cloudflared`. The sample uses an ordinary tag, `python:3.13-slim`, and installs its dependency at launch with `sh -c "pip install --quiet mcp && python hello_server.py"`.

The `cloudflared` definition shows how closely it is tied to the proxy:

```yaml
cloudflared:
  image: cloudflare/cloudflared@sha256:0e56c13c7058fcef9c4f0e7d83372f82330548dbf8f8b366f3d8b506526d93b2
  command: tunnel --no-autoupdate run --url http://localhost:8080
  environment:
    - TUNNEL_TOKEN
  network_mode: "service:mcp-proxy"
  restart: unless-stopped
```

Its URL targets port 8080, where the proxy's `listen_addr: ":8080"` setting listens. It declares no volumes. The other two services do, and every mount carries the read-only flag `:ro`. The proxy receives `./config/mcp-proxy.yaml` as `/etc/mcp-gateway/config.yaml` and `./data` as `/data`, and the sample receives `./hello_server.py` as `/app/hello_server.py`.

This arrangement, with manually provisioned credentials, is the shortest path for local testing. Production has two other paths. Deploy with Docker Compose is a hardened single-host deployment that works with or without programmatic access. Deploy with Helm targets Kubernetes and manages credentials automatically.